A finance partner sees a size score beside each application in a modernization heat-map and asks how many months of staff time it stands for. It stands for none. The score is the COCOMO index from the `modernize-assess` command of the code-modernization plugin for Claude Code, computed from KSLOC, the thousands of source lines in a system:

```
2.94 × KSLOC^1.10
```

The command treats this number as "a relative size measure for ranking systems, never a timeline or a cost". Its stated reason is that the formula assumes human-team productivity. Accordingly, Claude is told to label the column "index" and never to print person-months, a date or a duration. The finance partner can use the figure to see that one system is larger than another, and the assessment does not convert it into a schedule or a budget.